**Design note: an agent that combines bash, text editor and code execution tools**

This design gives Claude three tools on the Messages API. The main concern is knowing where each command runs and who holds its state.

*Editing and running.* The bash tool and the text editor tool form a natural pair. Claude changes a file with the text editor tool and then requests, through the bash tool, the command that executes it, such as `pytest && coverage report` after a fix or `npm install && npm run build` after a dependency change.

*Ownership of the shell.* The bash tool is client-side. Claude only names commands; our application runs them and must keep the shell session alive from turn to turn. If we lost the process, the working directory and environment variables would go with it.

*Two execution environments.* Adding the code execution tool introduces Anthropic's sandboxed container next to our local bash session. These are separate, and no state passes between them. Our prompts should help Claude tell the two apart.

*Recovery.* For long-running workflows we use Git as a checkpoint-and-recovery mechanism, committing with `git status && git add . && git commit -m "message"`.

*Data handling.* The bash tool, which runs in our environment, is eligible for HIPAA readiness and for zero data retention on `/v1/messages` with the `bash` tool. For zero data retention, Covered Models are subject to restrictions.